**Q: I'm curious what things looked like at League before it went all in on Claude. Were people there just not using AI at all?**

They had AI assistants, but use was cautious. Anthropic's case study explains that League works in regulated healthcare, where each new tool must clear a high compliance bar before touching real work. Before the company-wide Claude rollout, security reviews backed up about three weeks, and customer implementations ran on traditional healthcare timelines. Signy Roland, League's AVP of AI Transformation, described the earlier tools this way: "We had those tools, and it was creating tiny little pockets of efficiency for people in their day-to-day. But it wasn't transformational by any means."